**The newly added certificate row on an MCP tunnel's page**

The row that appears after an Owner adds a certificate authority (CA) to a Claude Enterprise MCP tunnel carries a fingerprint. Have the Owner copy it in full, and set it beside the SHA-256 fingerprint you printed locally from `ca.crt`. A difference calls for a narrow fix: the Owner revokes that one row and adds the file again. Other rows stay untouched, since revoking a CA in use makes requests fail.